The environment key that a developer's worker uses with a self-hosted Claude Managed Agents server has a clear replacement rule: if the worker sent it to `api.anthropic.com`, it must be replaced. The exposure can occur when an `ant beta:worker` command runs in a terminal where `ANTHROPIC_BASE_URL` is not set. Passing `--profile` offers no protection, since these `ant` CLI commands ignore the flag. Worker commands reach the self-hosted server once the variable holds its URL:

```bash
export ANTHROPIC_BASE_URL=https://cma.example.com
```